The `has_more` field in a window-polling response from Anthropic's Compliance API Activity Feed signals, when `true`, that the time window might hold more than one page of activities. There are two ways to handle it. Page within the window by sending the response's `last_id` as `after_id` on the next request, stopping once `has_more` is `false`, or query a smaller time window.